A script meant to look up a user's scheduled task, or to remove it, has nothing to call in the Compliance API, because listing, retrieval and deletion of the tasks themselves are all unsupported. An integration for a Claude Enterprise organization works with runs instead. When a Cowork scheduled task runs in the cloud, that run is available as a session, meaning a single conversation with Claude, and the listing that returns it is the remote session list.